The Data Engineering plugin in the Claude plugin marketplace is used by asking questions and giving commands in natural language. Its listing offers sample prompts, among them:

- "Create a new DAG that ingests data from S3 into Snowflake every hour"
- "Why did my ETL pipeline fail last night?"
- "Trace the upstream lineage of the orders table"
- "Help me migrate this DAG from Airflow 2 to 3"
- "Set up a dbt project with Cosmos in my Airflow environment"